**Vulnerabilities detected by claude-code-security-review: business logic to XSS**

The claude-code-security-review GitHub Action's README says its detection includes five further categories. Business logic flaws include race conditions and time-of-check-time-of-use (TOCTOU) issues. Configuration security includes insecure defaults, missing security headers and permissive CORS. Supply chain includes vulnerable dependencies and typosquatting risks. Code execution includes RCE (remote code execution) via deserialization, pickle injection and eval injection. Cross-site scripting (XSS) includes the reflected, stored and DOM-based forms.